Justin Watts, a Distinguished Engineer quoted on Anthropic's Claude on Google Cloud page, called getting Claude on Vertex AI "a win-win that makes life so much easier." Watts said the company gets a model that excels at tool calling, on a comprehensive platform that integrates with its core Google Cloud workloads like GKE (Google Kubernetes Engine) and Cloud Run. The testimonial does not name a specific Claude version.